Hooks in Claude Code fire on lifecycle events and bypass compaction entirely. Their configuration lives outside the main context, so their context cost is low, although some output, such as blocking errors, may return. Anthropic recommends hooks for deterministic automation: running linters, posting to Slack on completion, blocking commands, or backing up chat history on `PreCompact`.